# How to create your first Managed Agents agent with curl

Managed Agents is a beta of the Claude API, and an agent comes into existence through its Create Agent endpoint: `POST https://api.anthropic.com/v1/agents` with a JSON body.

**1. Prepare the headers.** The example call to `api.anthropic.com` carries four of them:

- `Content-Type: application/json`
- `anthropic-version: 2026-10-21`
- `anthropic-beta: managed-agents-2026-04-01`
- `Authorization: Bearer $ANTHROPIC_API_KEY`

The `anthropic-beta` value is mandatory. The endpoint is in beta, so each request has to name `managed-agents-2026-04-01` there.

**2. Send the request.** Put your key in `ANTHROPIC_API_KEY` and run the command below. The `'\''` sequence in the system prompt places an apostrophe inside a single-quoted shell string.

```bash
curl https://api.anthropic.com/v1/agents \
    -H 'Content-Type: application/json' \
    -H 'anthropic-version: 2026-10-21' \
    -H 'anthropic-beta: managed-agents-2026-04-01' \
    -H "Authorization: Bearer $ANTHROPIC_API_KEY" \
    -d '{
          "model": {"id": "claude-opus-5-5", "effort": "high", "speed": "standard"},
          "name": "My First Agent",
          "description": "A general-purpose starter agent.",
          "metadata": {"foo": "bar"},
          "multiagent": {"type": "multiagent_20261001", "workflows": {"type": "enabled"}},
          "system": "You are a general-purpose agent that can research, write code, run commands, and use connected tools to complete the user'\''s task end to end.",
          "tools": [{"type": "agent_toolset_20260401"}]
        }'
```

**3. Check the result.** Status 200 means the agent exists. The body is an agent object marked `"type": "agent"`. It has an `id` that looks like `agent_011CZkYpogX7uDKUyvBTophP`, the timestamps `created_at` and `updated_at`, `"archived_at": null` and `"version": 1`. The version number begins at 1 for a new agent and goes up whenever the agent is modified.